A travel app looks up weather through a tool, and its developer wants to see the tool's arguments while Claude is still producing them. He expects to need a separate service for this.

None is needed. Fine-grained tool streaming, which delivers tool input without server-side buffering or validation, is used through the Messages API, where its status is Available for all models. With the Python SDK, he sets `eager_input_streaming` on the tool and streams the request:

```python
client = anthropic.Anthropic()

with client.messages.stream(
    model="claude-opus-5-6",
    max_tokens=1024,
    tools=[{
        "name": "get_weather",
        "description": "Get current weather for a city",
        "eager_input_streaming": True,
        "input_schema": {
            "type": "object",
            "properties": {"city": {"type": "string"}},
            "required": ["city"],
        },
    }],
    messages=[{"role": "user", "content": "Weather in Paris?"}],
) as stream:
    for event in stream:
        if event.type == "content_block_delta" and event.delta.type == "input_json_delta":
            print(event.delta.partial_json)
```

The fragments are unvalidated, so any later parse of the joined string needs a guard.